`jwks.type` determines whether Anthropic fetches a federation issuer's URL in the Claude API (beta). With `discovery` and no `discovery_base` set, the `issuer_url` must be publicly reachable over HTTPS, because Anthropic retrieves the OIDC discovery document from it. With `explicit_url` or `inline`, the issuer URL is never fetched; its only use is to be matched against the `iss` claim of the incoming JSON Web Token (JWT).